The `virtual-agent/web` skill, part of the partner-built Zoom plugin in Anthropic's knowledge-work-plugins repository, is marked `user-invocable: false` in its frontmatter, the metadata block at the top of its SKILL.md file. The same block lists seven triggers for this skill on Zoom Virtual Agent web embeds, mixing plain phrases with code-style identifiers:

```yaml
user-invocable: false
triggers:
  - "virtual agent web"
  - "zoomCampaignSdk"
  - "zcc-sdk"
  - "campaign embed"
  - "entry id"
  - "waitForReady"
  - "engagement_started"
```